**Q: I run legal ops and keep walking into calls with our law firms underprepared on billing. Does Anthropic have a worked example for that?**

Yes. Claude Academy has a use case called Outside counsel management. It is a legal workflow built for Claude Cowork and is listed at 10 minutes. Its purpose is to surface two things before you speak with a firm's relationship partner: billing entries that are off-pattern against your own outside counsel billing guidelines, and matters whose spend is drifting against budget. Claude pulls the billing and matter data from a connected matter system, then produces a variance table and draft talking points for the partner conversation.